**Are there settings that switch off Claude Code's built-in credential hiding as a side effect?**

Two can. Claude Code's Bash sandbox normally hides a default list of credential locations, including `~/.aws`, `~/.azure`, and most of `~/.ssh`, from sandboxed shell commands on macOS, Linux, and WSL2 (v2.1.341 or later). Disabling the sandbox's filesystem isolation can turn that whole list off. On Linux and WSL2, setting the `CLAUDE_CODE_SUBPROCESS_ENV_SCRUB` environment variable can have the same effect. In both cases the entire list is affected, not a single path, so if you've done either one, don't count on those credential locations still being hidden from the commands Claude runs.